# Moving from `mcp-client-2025-11-20` to `mcp-client-2026-09-15` in a Python client

The beta `mcp-client-2026-09-15` is available on the Claude API and on Claude Models on Google Cloud (Anthropic managed). It includes `mcp-client-2025-11-20`, so you swap one header for the other.

**What you gain.** Sent together with `inline-tools-2026-09-15`, it lets you bring in an MCP connector server by value after a conversation has begun. Under the inline tools beta, `tools` is sent unchanged from the first request onward and each change is one appended `role: "system"` message, which leaves earlier `thinking` blocks verifying under preserved thinking. With both headers, the `definition` in that message's `tool_addition` block can be an `mcp_toolset`. Connection details do not go in the message; they stay in `mcp_servers`.

**What to change when reading responses.** When the API fetched a server's tool list for a response, that response opens with `mcp_tool_listing` blocks, one for each server fetched. The first content block may therefore not be the one you want:

```python
# content: the response's content blocks, as dicts
# Before: first = content[0]
first = next(b for b in content if b["type"] != "mcp_tool_listing")
```

**What to leave alone when storing responses.** Skip the listing blocks only while reading. The history keeps the assistant message as it arrived:

```python
messages.append({"role": "assistant", "content": content})
```

Every request that carries an `mcp_tool_listing` block also needs the `mcp-client-2026-09-15` header. Once the blocks are sent back, later requests reuse the tool list and do not ask the MCP server for it again.